**Q: Committed our self-hosted pool's `ccpool_` ID to `.claude/settings.json`. Claude Code doesn't use it. Bug?**

No, that behavior is deliberate. An ID starting with `ccpool_` identifies a self-hosted environment. As the value of `remote.defaultEnvironmentId`, the default environment for cloud sessions created from the CLI, it takes effect only from user settings (`~/.claude/settings.json`), managed settings that your organization deploys, or the `--settings` flag.

Claude Code ignores a `ccpool_` ID in a repository's project settings (`.claude/settings.json`) and local settings (`.claude/settings.local.json`). The rule stops a checked-in file from steering sessions onto a self-hosted environment that the user never chose.

Run `/remote-env` to see which value was ignored, then move the ID to one of the three places that accept it.